**Q: The eval runs cleanly and gives a plausible percentage, so I assumed it's sound. How could tuning my Claude app against it still be wasted effort?**

A: A plausible number proves little, and two faults can hide behind it. The mechanism you are tuning may be disconnected from the app, or the headline number may be aggregated wrongly from the individual cases. With either fault, eval hill-climbing (changing the app and re-running the fixed eval round after round) improves an artifact and ships nothing. Prove two things before the first round: that the mechanism is really wired in, and that the headline score can be recomputed from the raw per-case results.